A site manager at a building firm coordinates three crews through Slack and spends part of every afternoon switching between that app and Claude. She drafts an update with Claude, copies it across by hand, and later pastes old conversations back in when she has a question about them. She wants to know whether the two can be linked so that the copying stops.

The Slack connector, listed in the Claude marketplace on claude.com, makes that link. It connects Claude to Slack so that Claude can do three things there: send messages, create canvases, and fetch Slack data. Sending messages covers her outgoing updates, and fetching data covers the conversations she has been pasting in. The listing sums the connector up as "Send messages, create canvases, and fetch Slack data". To start, she opens the listing and selects Add to Claude, which opens in a new tab.